**Glossary: terms from Rakuten's work with Claude Fable 5**

These terms appear in Anthropic's July 20, 2026 article featuring Yusuke Kaji, General Manager of AI for Business at Rakuten.

**AI-nization.** This is Rakuten's name for its company-wide project to bring AI into everything it does for three groups: customers, business partners, and employees.

**Stretch tasks.** Kaji said Rakuten prepares these for each new Claude, in the way a good leader sets stretch goals for their people. He likened each round of model testing to a "new quest." Over nearly a dozen launches his work grew from shipping production software with Claude Code to building custom Claude Managed Agents for teams throughout Rakuten.

**Self-verification.** The term refers to a model checking its own work as it proceeds. In Kaji's experience, models before Claude Fable 5 lacked it, so an early wrong turn passed unnoticed and compounded. That made unattended multi-hour work a gamble: one bad assumption could waste a five-hour or full-day run unless someone checked in.

**Taste alignment.** Kaji coined this phrase for a model's judgment on ambiguous calls lining up with his team's. He found it smoother with Claude Fable 5 than with any earlier Anthropic model or any other model Rakuten had used.

**Model–task fit.** Kaji said society had not yet found this for Claude Fable 5, although the model already stood out as one that "crossed the line and came over to our world." He also held Anthropic to its own advice: build for the model arriving in three or six months rather than the current one.